A video-production assistant is paused on an open tool call when the editor types a new request and changes the project's frame rate. The developer wants to pass along both now.

Normally Claude Managed Agents (beta) blocks this. While a session is idle with a `requires_action` stop reason, meaning tool events are pending, a `system.message` must trail a tool result in the same request. Sessions with async tools, where the agent calls its tools from scripts it writes, are the exception: they can accept a `user.message` with a `system.message` after it. In Python:

```python
client.beta.sessions.events.send(
    session.id,
    events=[
        {
            "type": "user.message",
            "content": [{"type": "text", "text": "Draft captions for scene two."}],
        },
        {
            "type": "system.message",
            "content": [{"type": "text", "text": "The project now uses 24 fps."}],
        },
    ],
)
```

Keep the user message first. The primary model must still support mid-conversation system messages.